Zoom WebSockets have lower latency than Zoom webhooks, according to the comparison in the Zoom plugin's guide "Retrieve Meeting Details and Subscribe to Events". The guide attributes this to the persistent connection that a WebSocket uses. Webhooks, the server-side HTTP way of receiving Zoom events, are listed with higher latency because each event is a new HTTP request.